**Q: Running Opus 5 in Claude Code on the Anthropic API, thinking off, effort set above `high`. Which effort level actually gets sent?**

Claude Code sends `high`. Effort level controls how deeply the model reasons, and some models don't accept a level above `high` together with thinking turned off. When extended thinking is off on the Anthropic API, Claude Code substitutes effort `high` for the higher level on models it knows reject that combination, and Opus 5 is one of them.

Thinking is off when, for example, a settings file contains `{"alwaysThinkingEnabled": false}`. To avoid this substitution on Opus 5, leave thinking on, which is the default for models that support it.